# Code review: a Python helper that sets inference geography for the Claude API

A pull request adds this function, which edits a dictionary of Claude API request parameters:

```python
def apply_geo(params, us_only):
    params["inference_geo"] = "us" if us_only else "global"
    return params
```

**Comment 1: the parameter is sent to every model.** Support for `inference_geo` starts with Claude 4.6. An earlier model, such as Claude Haiku 4.5, returns a 400 error for any request that includes the parameter, and such models are always billed at standard pricing. Global routing is the default and has no multiplier, so the `"global"` branch can be dropped.

```python
def apply_geo(params, us_only, is_4_6_or_later):
    if us_only:
        if not is_4_6_or_later:
            raise ValueError("inference_geo needs Claude 4.6 or later")
        params["inference_geo"] = "us"
    return params
```

**Comment 2: the description says only fresh tokens cost more.** With `inference_geo: "us"`, the 1.1x multiplier reaches input tokens, output tokens, prompt cache writes and prompt cache reads. A cache read (hit) retrieves stored prompt content, and its price per million tokens varies by model:

| Model | Hit, global | Hit, US-only |
| --- | --- | --- |
| Claude Sonnet 5.6, Sonnet 5.5 | $0.10 | $0.11 |
| Claude Opus 5.6, Opus 5.5, Fable 5.2, Mythos 5.2 | $0.20 | $0.22 |
| Claude Fable 5.1, Mythos 5.1 | $0.25 | $0.275 |

For Claude Haiku 5.5, the higher prices charged on prompts over 100,000 tokens are multiplied by 1.1 too.

**Comment 3: the Foundry path differs.** For Claude in Microsoft Foundry, deployments hosted on Azure keep inference within the United States through the US Data Zone Standard deployment type. That type is equivalent to `inference_geo: "us"` and carries the same 1.1x multiplier.